**Getting refresh tokens takes two steps**

To renew a linked customer's access tokens without a fresh approval in the Linked billing beta, your app needs a refresh token, and getting one involves both a setting and a request. The setting is in the Claude Console: open the OAuth app's **Permissions** tab and switch on **Offline access**. The request happens each time a customer is sent to the approval page, where the scopes you ask for must be `billing:attribution offline_access`.